**Inviting people to a Claude Enterprise organization with the Admin API**

An invite is a pending offer of membership in a Claude Enterprise (claude.ai) organization. Calling `POST /v1/organizations/invites` sends the invitation email and returns the invite object. The server assigns the `expires_at` timestamp. The `role` field accepts only two values, `user` and `managed`.

The request authenticates with an Enterprise Admin API key, and the scopes on that key decide what it can create. Every invite needs `write:members`. A second scope, `write:rbac_groups`, is required in two cases: when `role` is `managed`, and when the request passes a non-empty `rbac_group_ids`.

`rbac_group_ids` is optional. It holds group IDs, each beginning with `rbac_group_`, and the person is assigned to those groups on accepting the invite. The additional scope exists because joining a group can grant the permissions attached to that group's roles.

In the Python SDK, an invite that uses both features looks like this:

```python
client = anthropic.Anthropic()

invite = client.organization.invites.create(
    email="newhire@example.com",
    role="managed",
    rbac_group_ids=["rbac_group_01UvWxYzAbCdEfGhIjKlMn"],
)

print(f"expires_at: {invite.expires_at}")
```

The response describes the new invite:

```json
{
  "type": "invite",
  "id": "invite_01QrStUvWxYzAbCdEfGhIj",
  "email": "newhire@example.com",
  "role": "managed",
  "invited_at": "2026-07-06T16:20:11Z",
  "expires_at": "2026-07-27T16:20:11Z",
  "accepted_at": null,
  "status": "pending",
  "rbac_group_ids": ["rbac_group_01UvWxYzAbCdEfGhIjKlMn"]
}
```

The ID carries the `invite_` prefix. While the status is `pending`, `accepted_at` is null.